**Shipping Python, Yarn, pnpm, git or native-build dependencies in a Claude Code plugin**

A plugin author may rely on a Python library, lock packages with Yarn or pnpm, pull a dependency from git, or use a package that only builds through its lifecycle scripts. Claude Code's automatic install, which handles registry npm and Bun packages pinned in a supported lockfile, can't deliver any of these in working form. The fix is to write a plugin hook that performs the install itself and targets the plugin's persistent data directory, available as `${CLAUDE_PLUGIN_DATA}`.